Logs from a ticket-resale chat assistant show its token helper running once for every customer message. The developer had assumed the function would be called only occasionally.

This is how a token provider behaves in the SDK client for Claude Models on Google Cloud (Anthropic managed). A token provider is a function or token source that returns an access token, and the client asks it for one on every request. Caching and refreshing are the developer's job, so the helper should reuse a token and replace it before it expires. Go is the exception: its client takes an `oauth2.TokenSource` and caches the token until expiry.

| SDK | Option |
| --- | --- |
| Python | `token_provider` |
| TypeScript | `bearerTokenProvider` |
| C# | `GoogleCloudClientOptions.TokenProvider` |
| Go | `TokenSource` |
| Java | `.bearerTokenSupplier()` |
| PHP | `tokenProvider` |
| Rust | `Auth::token_provider()` |

The option is passed when the client is created.